A person who maintains one Model Context Protocol (MCP) SDK and notices something to improve in the documentation is welcome to work on it, even though that area is not theirs. MCP encourages improvements to any part of the project regardless of who is formally assigned to it. The encouragement is addressed both to Maintainers, who steward specific areas, and to Core Maintainers, who steer the project as a whole.